A ticket on a film-festival team's board reads, "Make sure the scheduling agent reasons carefully on every model we try." The agent runs in Managed Agents and arranges screenings across venues. The assigned developer plans one checklist item per model to switch the behavior on.

No switching is needed. Thinking, where Claude works through a problem before answering, is always on in Managed Agents, for all models. Managed Agents sets the thinking configuration itself, so the agent definition has no `thinking` field to fill in and no way to disable it.

The available control is effort, set on the agent's model, which changes how readily and how deeply Claude thinks. To confirm activity, the developer can watch for the `agent.thinking` session event. That event reports that thinking happened and carries no text.